# Glossary: Easily Confused Terms in the Claude Sonnet 4.6 Specification

**Reliable knowledge cutoff and training data cutoff.** These are separate dates. The first is the date through which a model's knowledge is at its most extensive and reliable, and for Claude Sonnet 4.6 it is August 2025. The training data cutoff for the same model is January 2026, five months later.

**Legacy and retired.** Claude Sonnet 4.6 carries the status "Active (legacy)": it remains available although a newer Sonnet model exists. Retirement is a later event, which for this model comes no sooner than February 17, 2027.

**Context window and max output.** The context window of Claude Sonnet 4.6 is 1M tokens. Max output is a different number, 128K tokens, and it describes the synchronous Messages API.

**Input types and output types.** A request to Claude Sonnet 4.6 may contain text and images. The response is text.

**Tokens and words.** The conversion depends on the tokenizer. Claude Opus 4.7 introduced the current one, on which 1M tokens holds roughly 555k words or 2.5M Unicode characters. On models before it, 1M tokens holds about 750k words, and 200k tokens is roughly 150k words. Two models with the same 1M-token window can therefore hold different amounts of text.

**Adaptive thinking and extended thinking.** Adaptive thinking leaves the amount of thinking to the model, with the effort parameter as the steering control, and Claude Sonnet 4.6 supports it. Extended thinking is the manual `budget_tokens` mode from earlier models, and it is deprecated on Claude Sonnet 4.6.